A trip-planning agent on Claude Opus 4.7 looks up trains, ferries and guesthouses through tools. To keep it from researching endlessly, the developer counts tokens in application code and inserts notes such as "about half your allowance is left" between turns.

Task budgets do that job on the platform. They launched in beta on Claude Opus 4.7 on April 16, 2026. The developer gives Claude a token budget for the full agentic loop, and it covers thinking, tool calls, tool results and output together. Claude Opus 4.7 sees a running countdown and uses it to prioritize work and to finish gracefully as the budget is consumed, so the hand-written notes can go.

Requests include this beta header:

```
task-budgets-2026-03-13
```

The budget is advisory: it is guidance that the model plans its work around.